A plugin author suspects her hooks return far too much text, and she has been piping their output through a character counter by hand.

On Claude Code v2.1.280 or later, the OpenTelemetry event `claude_code.hook_execution_complete` measures this for her. `stdout_chars` is the total characters of stdout across the matching hooks that succeeded. `additional_context_chars`, `system_message_chars`, and `initial_user_message_chars` are the total characters of `additionalContext`, `systemMessage`, and `initialUserMessage` that the matching hooks returned. `num_outputs_persisted` counts the hook outputs that went over the 10,000-character cap and that Claude Code saved to a file. A value above zero there tells her at least one output exceeded the cap during that run. All five attributes require v2.1.280 or later, so she should check the version on any machine whose events lack them.